**Q: I'm new to this, and our Claude invoice lists "CCU" where I expected tokens. What is a CCU?**

CCU stands for Claude Consumption Unit. It is a unit of measure that exists solely for invoicing on Marketplace Platforms such as Claude Platform on AWS and Claude in Microsoft Foundry, where usage is invoiced in CCUs in place of a per-million-token (MTok) figure.

The price is fixed at $0.01 USD per CCU. One hundred CCU therefore stands for $1.00 USD of fees owed, calculated at the applicable Claude API prices after any discounts. To read your invoice in dollars, divide the CCU count by 100: a line of 4,500 CCU represents $45.00 USD.